**If I delete a memory that contains a leaked secret, is the secret gone from the store?**

Not yet. In Claude Managed Agents memory stores (beta), deleting a memory doesn't delete its versions, the immutable snapshots written on every change. Redact the version that holds the secret. In Python, with `version_id` identifying that version and `store` the memory store:

```python
client.beta.memory_stores.memory_versions.redact(
    version_id,
    memory_store_id=store.id,
)
```

The same call serves for removing PII or fulfilling a user deletion request.

Deleting first is still a valid order, because the current head version of a live memory can't be redacted. Either delete the memory or write a new version over it, and then redact the old version.